A freelance cloud consultant, Marek, is setting up Terraform for a client whose encryption key sits in Amazon's key service. He would like a working starting point to copy rather than piecing the syntax together from a schema.

The example usage for the `anthropic_external_key` resource in the Anthropic Terraform provider (public beta) declares an AWS key like this:

```terraform
resource "anthropic_external_key" "example_external_key" {
  provider_config = {
    aws = {
      kms_arn = "arn:aws:kms:us-east-1:111122223333:key/abcd1234-5678-90ab-cdef-000011112222"
    }
  }
}
```

The block creates a CMEK external key config, an organization-scoped record that workspaces attach to. It needs nothing beyond `provider_config`, the single required argument, which here holds an `aws` object with `kms_arn`. The ARN is a sample, so Marek puts the full ARN of the client's AWS KMS key in its place. The example leaves out `region`, which is derived from `kms_arn` when omitted.